**Q: When exactly does a thinking summary reach my client on Claude Opus 5.6? I built around getting it bit by bit while the model reasons.**

It comes later than that design expects. Claude Opus 5.6 sends each thinking summary only after the reasoning has ended, so the summary can't serve as a live sign of activity.

For an interface that streams summaries, there are two fixes. You can replace the summaries with thinking titles, which are in beta, or you can show progress in some other way.

Look at your timeouts as well. If requests go through LiteLLM, or through any client that waits for text, raise the timeout when you move to Claude Opus 5.6.